**We already use `@Generable` with Apple's on-device model. Will the same struct work after swapping in Claude Sonnet 5, or do I rewrite it?**

Keep it. Claude for Foundation Models, the beta Swift package for the OS 27 betas, fills `@Generable` types through structured outputs, so you get a typed value back:

```swift
@Generable
struct Trip {
  @Guide(description: "Destination city") var destination: String
}

let response = try await session.respond(to: prompt, generating: Trip.self)
print(response.content.destination)
```

The selected model must have the structured output capability. Every compiled-in model constant has it, including `.sonnet5`. If you pick a model that lacks it, the package throws `LanguageModelError.unsupportedGenerationGuide`; it does not silently degrade.